**Finding the API-run calls for a given turn span**

*I have the turn span in my OpenTelemetry backend and want the calls that ran during it. Claude Managed Agents, async tools enabled. Do I look at siblings, children, or something under a script node?*

Look at its children. With async tools in the Claude Managed Agents beta (`managed-agents-2026-04-01`), the span of a call that the API runs is nested under the turn span in which the call runs. There is no script node to search, since a script has no span. Two limits apply to your query. A call that has no event has no span, so it won't be listed. Also, a turn span covers one period of `running`, so a turn that went idle at `requires_action` has several turn spans to check.